While setting up a game project, Hana adjusts how tightly Claude's shell commands are restricted in Claude Code. A message tells her nothing was changed, and she wonders where her choice was supposed to be stored.

Hana used `/sandbox`, the command for changing Bash sandboxing settings. Bash sandboxing limits where Claude's shell commands can write and which hosts they can reach. `/sandbox` saves changes to `.claude/settings.local.json`, and the error `Sandbox settings not changed` means Claude Code failed to save her change to that file.

The error message also gives a reason, which decides what she does next:

* If it starts with `Invalid JSON syntax in settings file`, she fixes the JSON in `.claude/settings.local.json`.
* For another reason, she restarts Claude Code in a folder she can write to, or sets the `sandbox` keys in `~/.claude/settings.json`.